Claude tool use, the feature that gives Claude access to external data, can feel confusing at first because the implementation does not follow the order of the conceptual steps. The logical flow runs from initial request to tool request, data retrieval and final response. Each step requires specific code components, and those components get built in a different order than they execute. With Claude on Amazon Bedrock, for example, the tool function is often written first even though the JSON schema and the ToolUse part come ahead of it in the flow.